**Grepping our C#, Ruby and PHP repos to swap Vertex clients for the Anthropic-managed equivalents. What maps to what?**

Each Anthropic SDK has one client for Claude Models on Google Cloud (Google managed) and a counterpart for Claude Models on Google Cloud (Anthropic managed). The basic pair is `AnthropicVertex` for Google managed and `AnthropicGoogleCloud` for Anthropic managed. Your three languages name them as follows:

- **C#:** `AnthropicVertexClient` pairs with `AnthropicGoogleCloudClient`.
- **Ruby:** `Anthropic::VertexClient` pairs with `Anthropic::GoogleCloudClient`.
- **PHP:** `Anthropic\Vertex\Client` pairs with `Anthropic\GoogleCloud\Client`.

In each line, the first name is the Google managed client and the second is the Anthropic managed one. Renaming the client isn't the whole move. Access to each offering is granted through its own IAM roles, and moving to the Anthropic managed offering has its own set of steps.